# Worked example: a product with sizes in the commerce-agents shopping agent

Suppose ACME, the fictional company used throughout Anthropic's anthropics/commerce-agents repository, sells a jacket in several sizes. This example follows the jacket through three modules of `shopping_agent`, the core Python package of the repository's shopping agent.

**Representing the jacket.** Product shapes are defined in `types.py`. The jacket as a whole is a family record, which has `options` (here, size) and `variants` (the individual sizes on sale). The variants carry `option_values` and `variant_of`. The same module also defines the cart, orders, policies, disclosures, `ShoppingSessionContext` and `ShoppingSessionState`.

**Adding it to the cart.** A customer asks for the jacket without naming a size. The relevant rule is the options hold in `gates.py`, under which a family is added to the cart as one of its variants. What goes into the cart is therefore a particular size of the jacket. Three other controls share that module: cart provenance, quantity caps and the per-session write lock.

**When the jacket cannot be supplied.** The module `backend.py` has two names for two different situations. If the medium jacket is in the catalog but out of stock, the case is `Unavailable`. If the customer asks about one item or one seller that is not served, the case is `NotOffered`.